**A status board that refreshes too eagerly**

A print shop's order board rechecks the details of every customer artwork file stored with Claude, once every few seconds. With a few hundred open orders, the traffic grows quickly, and the developer wonders where the ceiling is.

For the Files API, file-related calls are limited to approximately 500 requests per minute. Getting file metadata is free, as are uploads, downloads, listings and deletions, but being free of charge doesn't exempt these calls from that limit. Three hundred files checked every ten seconds would amount to 1,800 calls a minute, well over it. Refreshing less often, or caching the details in the shop's own database, brings the volume down. Because the figure is approximate, the board should leave some margin. If the business truly needs more, the way to request a higher limit is to contact Anthropic sales at sales@anthropic.com.